**Session threads through Google Cloud (Anthropic managed)**

*What's the URL and auth for listing Managed Agents threads on the Anthropic-managed Google Cloud offering?*

On Google Cloud (Anthropic managed), List Session Threads, a Managed Agents beta endpoint, is served from `claude.googleapis.com`. The project and the workspace ID are part of the URL path, and the usual `/v1/sessions/$SESSION_ID/threads` path follows `/invoke`:

```bash
curl https://claude.googleapis.com/v1/projects/$ANTHROPIC_GOOGLE_CLOUD_PROJECT/locations/global/workspaces/$ANTHROPIC_GOOGLE_CLOUD_WORKSPACE_ID/invoke/v1/sessions/$SESSION_ID/threads \
    -H 'anthropic-version: 2026-10-21' \
    -H 'anthropic-beta: managed-agents-2026-04-01' \
    -H "Authorization: Bearer $(gcloud auth application-default print-access-token)"
```

Authentication is a bearer token that `gcloud auth application-default print-access-token` prints, so the command runs gcloud inline to fill in the `Authorization` header. The location segment in this URL is `global`. The request also sends `anthropic-version: 2026-10-21` and `anthropic-beta: managed-agents-2026-04-01`.